**Sample prompts for the Zoom plugin's MCP search patterns?**

The "Search and Act" guide in the Zoom plugin's zoom-mcp skill, from Anthropic's knowledge-work-plugins repository, lists four. One finds meetings on a topic and summarizes them: "Find meetings about the product launch in February and summarize them." Another pulls a past meeting's recording resources: "Look up last week's all-hands and pull the recording resources." A third builds a document from a recap: "Search for Q1 planning discussions and create a Zoom Doc from the recap." The last, "I need to reschedule a meeting", is treated differently, and the guide hands it off to the plugin's REST API skill.